`meta-audience-overlap`, one of the skills in the Claude marketplace plugin Meta Ads Skills by PaidSync.ai, finds Meta ad sets that aim at the same people. It looks at every active ad set and compares locations, ages, custom and lookalike audiences, exclusions and interests. Pairs of ad sets that compete in the same auction get flagged.